"Structured outputs" is the name of a stable Claude Platform feature for controlling the shape of a reply. The developer writes a JSON schema, which is a description of the fields and types that a JSON document should have, and includes it in the request. Claude's response then follows that schema. The benefit is predictability, because code that reads the answer knows in advance what layout to expect. The feature works with supported models such as `claude-opus-5-6`, `claude-sonnet-5-6` and `claude-haiku-5-5`.